Sending a signature request directly from a template is the job of `lumin_send_signature_request_from_template`. Alongside it sit three tools devoted to templates themselves, named `lumin_get_templates`, `lumin_get_template_details` and `lumin_generate_document_from_template`. All four belong to Lumin, the Claude marketplace plugin whose listing says it is useful for reusing standard templates without starting from scratch.